The Anthropic Terraform provider's data sources for Claude Tag (beta, Claude Enterprise organizations only) come in singular and plural pairs:

| Data source | Reads |
| --- | --- |
| `anthropic_beta_claude_tag_slack_channel` | One channel |
| `anthropic_beta_claude_tag_slack_channels` | Channels set up in a workspace |
| `anthropic_beta_claude_tag_slack_workspace` | One workspace |
| `anthropic_beta_claude_tag_slack_workspaces` | Your workspaces that are set up |
| `anthropic_beta_claude_tag_bundle` | One Bundle |
| `anthropic_beta_claude_tag_bundles` | Your organization's Bundles |
| `anthropic_beta_claude_tag_bundle_target` | One Bundle target |
| `anthropic_beta_claude_tag_bundle_targets` | A Bundle's targets |

A Bundle target attaches a Bundle to a channel or workspace.